**Q: Shipments and checks in LZ Virtual Mail: trackable from Claude?**

Yes. LZ Virtual Mail, the Claude Marketplace listing for LegalZoom's postal mail digitizing service, lets you track shipments and available check-forwarding activity from Claude. Two of its listed tools are named for these subjects: `get_shipment_by_mail_item` for shipments and `get_check_deposit_by_mail_item` for check deposits. The check tracking covers available activity only, and some features depend on your account, plan, verification status and the actions available for each mail item. You need a LegalZoom Virtual Mail account for any of it.